Owen's Claude Code plugin already includes a specialised reviewer, and he wants a shortcut that hands a whole directory over to it for a thorough look. He is unsure how the shortcut should call it.

The "Agent Integration" pattern in the command-development skill of Anthropic's plugin-dev plugin delegates a complex task to a plugin agent by naming that agent in the prompt. In the example `commands/deep-review.md`, `@$1` references the file or directory given as the first argument:

```markdown
---
description: Deep code review using plugin agent
argument-hint: [file-or-directory]
---

Initiate comprehensive code review of @$1 using the code-reviewer agent.
```

The command closes with a note on the mechanism: "This uses the Task tool to launch the plugin's code-reviewer agent for thorough analysis." Owen can follow the same shape and put his own agent's name in the sentence.